**Q: We run our own tool loop against Claude Opus 5.6 on the Claude API. Is there a recommended way to nudge it for a status note only when it has gone silent?**

There is a pattern for this, called "Reminding a quiet agent to send progress updates." It has two parts. Count the agent's silent tool-calling steps, meaning those that arrive without a progress update (the short note written before a tool call). Then send a turn-scoped system message that asks Claude for an update.

For spotting updates, `display: "updates"` with the `thinking-display-updates-2026-08-18` beta helps, because every `thinking` block that has text is then a progress update. The reminder suits long chains of tool calls and higher effort settings, which is where Claude Opus 5.6 writes fewer updates.